**identify-clients-affected-by-change**

`identify-clients-affected-by-change` is a skill included in the Wealthbox plugin for Claude, which supplies advisor workflows for Wealthbox CRM. The skill reads an external change and makes two determinations from it. First, it works out which Wealthbox clients or prospects are likely to be affected. Second, it determines what follow-up should occur.